A professor or instructional designer may want students to develop AI fluency in an instructor-led class and may also need a way to evaluate it. That work calls for assessment strategies, well-designed assignments, and a way to apply the ideas within a particular discipline. Claude Academy covers those three needs, on top of the 4D AI Fluency Framework, in its course Teaching AI Fluency.